**Showing Claude Code a screenshot, mockup, or PDF**

When a bug is easier to show than describe, or a mockup or reference document should guide the work, drop the file straight into the prompt of Claude Desktop's Code tab or pick it through the **+** button next to the prompt box. Both routes attach it. Check the menu label in a WSL session: **Add files or photos** is the general option, while **Add image** signals that only images can be attached. In that case, non-image files from the session's folder reach Claude through an @mention, which is `@` plus the filename.